**Listing models on the Claude API gave me `has_more` and `last_id`. Where's `next_page`?**

The Models API (`GET /v1/models`) doesn't return it. The Claude API has two cursor schemes for list endpoints. Many endpoints take a `page` query parameter and return `next_page`. The Models API, the Message Batches API, and several Admin API endpoints use the other one: they take `after_id` and `before_id` query parameters in place of `page`, and their responses carry `has_more`, `first_id`, and `last_id` in place of `next_page`. What you received is the expected shape for that endpoint. Check each endpoint's reference page for its exact pagination fields, particularly in the Admin API, where this applies to several endpoints.